A cloud run of Claude Code or the Warp Agent can begin in several ways for Warp users. They can launch it from the terminal itself, trigger it with code through an API or SDK, or set it off from Slack, Linear or GitHub using first-party integrations. The platform that orchestrates these cloud agents is Oz, which Anthropic's case study described as recently launched.